**Q: I've built tool integrations elsewhere, so I only need the field names. What does the finished tool schema look like for Claude on Amazon Bedrock?**

A: The final structure is a `toolSpec` that contains three things: `name`, `description` and `inputSchema`. The `name` identifies the tool, the `description` helps Claude understand when to use it, and `inputSchema` holds the detailed argument specifications. Here is the outline as a Python dictionary, with placeholders for the contents:

```python
{
    "toolSpec": {
        "name": "get_weather",
        "description": "...",  # several sentences about the tool
        "inputSchema": ...     # detailed argument specifications
    }
}
```

For this `get_weather` tool, the description runs to several sentences, and the `inputSchema` specifies a required `location` string.